**What comes back after archiving a Managed Agents session**

A client that archives a session through the Claude API's Managed Agents beta receives the session itself in the response body. The JSON can be recognized by its `type` field, whose value is `"session"`. Code that calls `POST /v1/sessions/{session_id}/archive` (the Archive Session endpoint) should therefore parse the result as a session object, and the name of that object type is `BetaManagedAgentsSession`.